`offline_access` is what brings a refresh token in Claude Platform OAuth, which is in beta. For a connection (the record of a link to your app), `auth.claude.com` returns an access token, and with `offline_access` it returns a refresh token too. The access token and the refresh token together are called the connection's OAuth tokens, a term whose meaning is specific to Claude Platform OAuth.